**Undoing a plugin withholding, and where it does not reach**

To bring back an organization-owned plugin that used to follow its marketplace's default for who can use it, remove the organization-wide setting written when it was withheld, and the default applies again. That write had given the plugin its own setting in place of the inherited one. While withheld this way, a plugin that already belongs to a Claude Tag Bundle can still load there. Both behaviors concern the organization-wide installation setting `not_available` in the Claude Enterprise Plugins API.